A clinical researcher lists three reasons she avoids AI at work. Her patient data cannot go into a chat, she cannot verify a confident paragraph of conclusions, and she would not know whether a delegated job was done properly. AI Fluency for Scientists, a beta course on Claude Academy for life scientists, has a learning goal for each concern. By the end of the course she should be able to get help analyzing sensitive data without sharing the data. She should also be able to ask for answers she can check, with the code, assumptions and sources shown. The third goal is handing off a whole workflow and testing whether she can trust the result. Most lessons are hands-on exercises in Claude.